Running a shared server that many AI applications call, Lindiwe built a lookup table recording who each caller is and what it supports when it first connects. The table drifts out of date whenever a connection drops.

The Model Context Protocol (MCP), version 2026-07-28, lets an MCP server identify the client without relying on connection state. Every request from an MCP client carries `io.modelcontextprotocol/protocolVersion` and `io.modelcontextprotocol/clientCapabilities` in its `_meta` object, and normally `io.modelcontextprotocol/clientInfo` as well:

```json
"_meta": {
  "io.modelcontextprotocol/protocolVersion": "2026-07-28",
  "io.modelcontextprotocol/clientInfo": {
    "name": "example-client",
    "version": "1.0.0"
  },
  "io.modelcontextprotocol/clientCapabilities": {
    "elicitation": {}
  }
}
```

Lindiwe's server can read these fields from each incoming request. It should tolerate a missing `clientInfo`, since clients include their identity unless configured not to, while the version and capabilities fields are required on every request.